Several dashboards generated from loosely worded briefs come back looking alike, and a follow-up of "don't use that color" only swaps in a second unchanging palette. This pattern points to the default visual style that Claude Sonnet 5 might adopt on open-ended design work. The style can read well in some cases, but dashboards, developer tools, fintech, healthcare, and enterprise apps may be poorly served by it. Generic requests, "make it clean and minimal" included, tend not to produce variety from Claude Sonnet 5.